**As far as I can tell, the Claude Skills API only lets you delete a whole skill, so there's no way to get rid of just one version. Correct?**

That's mistaken. The Claude API's beta Skills API has a Delete Skill Version endpoint that targets a single version. The path names both the skill and the version, and the same path with GET is Get Skill Version, which retrieves that specific version:

```
GET     /v1/skills/{skill_id}/versions/{version}   Get Skill Version
DELETE  /v1/skills/{skill_id}/versions/{version}   Delete Skill Version
```

Fill in `{skill_id}` with the skill's identifier and `{version}` with the version you mean. The skill-level Delete Skill call is a different endpoint, DELETE `/v1/skills/{skill_id}`, whose path has no version in it.